# Acceptance criteria for Agent Skill frontmatter

An Agent Skill is described in a file called `SKILL.md`, which has YAML frontmatter with two required fields, `name` and `description`. Together they make up the Skill's metadata. For all Skills, this metadata is the only thing pre-loaded at startup. Claude reads the `SKILL.md` file itself only once the Skill becomes relevant, and reads further files only as it needs them, so a Skill's tokens do not all carry an immediate cost.

A reviewer can accept or reject the frontmatter with this table.

| Field | Criterion | Reject when |
|---|---|---|
| `name` | Present | The field is missing |
| `name` | At most 64 characters | It has 65 or more |
| `name` | Lowercase letters, numbers and hyphens only | It has a capital, space or underscore, as in `PDF_Tools` |
| `name` | No XML tags | Any tag appears |
| `name` | No reserved words | It contains `anthropic` or `claude`, as in `claude-tools` |
| `description` | Present and non-empty | The field is missing or blank |
| `description` | At most 1,024 characters | It has 1,025 or more |
| `description` | No XML tags | Any tag appears |

One further check is about content rather than format. The `description` should say both what the Skill does and when to use it. A line such as "Analyzes spreadsheets" satisfies the length and tag rules but covers only the first half. "Analyzes spreadsheets. Use when the user asks for totals or trends in spreadsheet data." covers both halves.

XML tags are forbidden in both fields. The lowercase, number and hyphen restriction and the reserved-word rule are stated for `name`.